**A roughly 25% token reduction in Claude Code's review workflow**

Roughly 25% less token usage is the saving that the Claude Code changelog reports for one workflow improvement in version 2.1.196. The figure is approximate and is the changelog's own claim. It came from consolidation, with five cleanup finders combined into a single one. The workflow that received this change was `/code-review`.